Dmitri, a backend developer at a bike-sharing company, keeps a local copy of a stored troubleshooting document. Before editing it, he wants to confirm that his copy still matches the server's, and he asks whether a hash computed on his laptop will agree with the server's hash.

It will if the bytes are the same. In the Anthropic Terraform provider (public beta), the `anthropic_beta_memory` data source exposes `content_sha256`, the lowercase hex SHA-256 digest, 64 characters long, of the memory's UTF-8 `content` bytes. The server applies no normalization, so clients can compute the same hash locally. Dmitri can use it for a staleness check, where a mismatch means his copy differs from the stored memory. The same value can serve as a `content_sha256` precondition on update. The attribute is always populated, regardless of `view`.